An async call on the Claude Messages API is a tool call whose first result is a running result, meaning a `tool_result` block with `status: "running"`. Only a call to a custom tool that the request defines can become one. Four groups of tools fall outside that rule: server tools, tools of the MCP connector, the wait tool itself, and Anthropic-schema client tools such as bash, text editor, memory and computer use. Nothing in a custom tool's definition changes to make its calls async. The model must be Claude Opus 4.8 or newer.